Should drafted replies go straight to prospects? A revenue operations manager at a cybersecurity reseller asks this while planning how reps will use Claude for email, since automatic sending looks faster. John Albert, a business development rep at Anthropic, gives other business development teams a direct answer in his August 7, 2026 article: "Keep a person on every send." On Anthropic's business development team, Claude generates the drafts, but the reps still read, edit and send them. Albert describes the team's hourly inbox skill working this way: it scans a rep's inbox, finds every thread the rep needs to answer, and leaves a drafted reply for review. To follow his advice, the manager would have Claude stop at the draft and leave the final edit and the send to the rep.